**Q: Which calls does Anthropic's Rust SDK give me for federation rules?**

Federation rules, represented by the `FederationRule` type, are managed through `client.organization().federation().rules()`, which has five methods:

- `create(RuleCreateParams)` sends `POST /v1/organizations/federation_rules`.
- `retrieve(RuleRetrieveParams)` sends `GET /v1/organizations/federation_rules/{federation_rule_id}`.
- `update(RuleUpdateParams)` sends `POST /v1/organizations/federation_rules/{federation_rule_id}`.
- `list(RuleListParams)` sends `GET /v1/organizations/federation_rules`.
- `archive(RuleArchiveParams)` sends `POST /v1/organizations/federation_rules/{federation_rule_id}/archive`.

Each call has to be awaited. Awaiting `list` returns `Page<FederationRule>`, while `create`, `retrieve`, `update` and `archive` each return a single `FederationRule`. The path to the resource includes the `federation()` step between `organization()` and `rules()`.